Priya runs integrations at a logistics firm. A colleague mentioned that someone had proposed letting company sign-in govern how AI tools connect to internal servers, and she wants the exact reference for her team's design notes.

The proposal she needs is SEP-990 in the Model Context Protocol (MCP), titled "Enable enterprise IdP policy controls during MCP OAuth flows". IdP stands for identity provider, the system where employees log in. Aaron Parecki (@aaronpk) is the author, and it was created on 2025-06-04. Its type is Standards Track, its sponsor field reads None, and its pull request is #646 at https://github.com/modelcontextprotocol/modelcontextprotocol/pull/646. Its status is Final.

Priya can cite those details as they stand. Her notes should add that a Final SEP-990 records the design as accepted, and that the current MCP specification holds the authoritative requirements.